**The `--plugin-dir` flag**

`--plugin-dir` is a Claude Code flag that loads a plugin straight from its folder. A plugin is a directory of components such as skills, agents, hooks, and MCP servers, and most plugins are installed from a marketplace, a catalog that lists them. The flag skips that catalog: while you are developing a plugin, you can use `--plugin-dir` and work without any marketplace.